A sales director wants Claude to take down a pipeline summary it posted in Slack during the current session. Several reps have already replied beneath it. He wonders whether their comments will vanish, whether he can get the summary back later, and whether every trace disappears.

When Claude Tag, which is Claude working in Slack, deletes one of its own messages on an explicit request such as "`@Claude` delete that reply", three things follow:

* The message is gone permanently.
* If it started a thread that has replies, Slack keeps those replies, so the reps' comments stay.
* The session's transcript still contains the message, because deleting it from Slack doesn't remove it there.

Claude can do this only for messages the conversation's current session posted, and the request belongs in the thread where the message appeared.